A technology lead at a wealth firm has years of client history stored in one platform. Her advisors want that history on hand when they use an AI tool, and she wonders whether the access rules she already set up would still apply.

Salesforce addressed this on Anthropic's Claude for Financial Advisors page: "Connecting Salesforce to Claude lets the relationships firms have built on our platform travel with the advisor, within the permissions and controls they already have in place."

Salesforce's reason for the connection is that advisors do their best work with the full picture of a client in front of them. It said that, together with Anthropic, it is giving firms more ways to put trusted client data to work for the people they serve. By Salesforce's account, the firm's existing permissions and controls continue to bound the connection.